When Claude for Excel, PowerPoint, Word, or Outlook reads the list of MCP connectors on a user's Claude account, five outcomes are possible. A list that was read is recorded as `success`, a refused or failed request as `error`, a response slower than 5 seconds as `timeout`, and a missing Claude sign-in token as `no_auth`. A load still unfinished at the end of the turn is recorded as `not_attempted`, which third-party platform connections (Enterprise Admin Console-managed ones included) also report, since they skip the load. Your OpenTelemetry collector receives the outcome in `mcp.fetch_status` on the `agent.query` span.